Working upstairs on his accounts, Kenji hears a song drifting up from somewhere below. He likes it and wants to know what it is, but his family has speakers in several rooms and he can't tell which one it comes from.

He already has Claude open, and the Sonos plugin for Claude can show what's playing anywhere in a person's home. Two of the tools it lists bear on his question: `get_now_playing` and `get_households_and_groups_and_players`. The first name refers to the current audio, and the second to the households, groups and players of a Sonos system. Since the plugin controls Sonos directly from Claude, Kenji can put the question in the conversation he already has open and stay at his desk.